**Q: I can't find an `abovePrompt:` action for scrolling. How do I change the scroll keys for the band above the prompt in Claude Code?**

The band, the strip where mods draw buttons, input fields and selects, reuses the pane scroll actions. Its `AbovePrompt` context binds Up, Down, PageUp, PageDown, Home and End to `pane:scrollUp`, `pane:scrollDown`, `pane:pageUp`, `pane:pageDown`, `pane:top` and `pane:bottom`.

To change one of those keys for the band, bind the scroll action inside an `AbovePrompt` block of `~/.claude/keybindings.json`. This example sets K and J to scroll up and down:

```json
{
  "bindings": [
    {
      "context": "AbovePrompt",
      "bindings": {
        "k": "pane:scrollUp",
        "j": "pane:scrollDown"
      }
    }
  ]
}
```